Security vulnerability reports about an MCP server, plugin, app, Skill folder, or other software in an Anthropic directory may come from Anthropic or from third parties, and the developer needs a mechanism that accepts reports from both. Setting it up once is not sufficient, as it has to be maintained. Reports that arrive must be investigated with a reasonable standard of care. The obligation is written into the Anthropic Software Directory Terms.